Plain-language questions, with answers that rest on a client's actual documents and estate data, are what one Claude marketplace listing means when it says its plugin is built for the advisor workflow. The same listing states that the work stays within the authenticated access held by the advisor's firm. It is the listing for Wealth.com, the estate-planning plugin for financial advisors using Claude.